"AEO Skills: AI Visibility Audit and Reports", Atlan's plugin in the Claude marketplace, is intended for three kinds of work: answer engine optimization (AEO), generative engine optimization (GEO) and AI SEO. Its listing states a limit on its role: "It reports and advises: it does not write or publish content." The user gets findings and advice about their own website from the plugin.